A developer who is writing an MCP (Model Context Protocol) server in Python needs some way to check that it works before any full application is attached to it. The Python MCP SDK covers this need with a built-in tool that opens in a web browser and supports real-time testing and debugging of the server. That tool is the MCP Inspector.